**Q: Can I skip the SDKs and use the `ant` CLI with Claude Models on Google Cloud (Anthropic managed)? If my copy is too old, I assume it'll just error out.**

You can use `ant` in place of an SDK, but install or update to the latest version first, because an error isn't guaranteed. A version without support for Claude Models on Google Cloud (Anthropic managed) ignores the `ANTHROPIC_GOOGLE_CLOUD_*` variables, which are `ANTHROPIC_GOOGLE_CLOUD_PROJECT` and `ANTHROPIC_GOOGLE_CLOUD_WORKSPACE_ID`. One of two things follows:

* It sends the request to the Claude API, using any other credential you've set up.
* It fails with an authentication error.

In the first case, the request goes to the Claude API and bypasses the Google Cloud project and workspace that you set in those variables.